**Q: I'm new to this rollout and see several Datadog-looking hostnames tied to Claude Desktop. What are they for, and when must they be open?**

They belong to essential telemetry in Claude Desktop on third-party (3P), and your perimeter firewall should allow them while `disableEssentialTelemetry` is `false`. All seven are used for performance timing:

* `browser-intake-datadoghq.com`
* `browser-intake-us3-datadoghq.com`
* `browser-intake-us5-datadoghq.com`
* `browser-intake-ap1-datadoghq.com`
* `browser-intake-ap2-datadoghq.com`
* `browser-intake-datadoghq.eu`
* `browser-intake-ddog-gov.com`

Under the same condition, allow `claude.ai`, which serves both crash and error reporting and performance timing. Versions earlier than 18.19841.0 send crash and error reports to Sentry instead, so devices on those versions also need `sentry.io`, `*.sentry.io`, and `*.ingest.us.sentry.io`.